An effort sweep is an eval run repeated at several levels of the effort parameter, which controls thinking depth on Claude Fable 5.2. It belongs to the last review item in the migration from Claude Fable 5.1 to Claude Fable 5.2: rerun your evals on the new model. The sweep should begin at `high`, which is the default effort level for Claude Fable 5.2.